**Finding out what raised a task notification in the TypeScript Agent SDK**

A task notification is a turn that reaches a Claude Code session without a fresh user prompt. Its cause gets labeled in two situations: Anthropic servers confirmed the notification's provenance, or the application marked the message as its own scheduled run, which works from TypeScript Agent SDK v0.3.280. The label can say, among other things, `scheduled-trigger`, `peer-send-message` or `external-event`. Starting with Claude Code v2.1.213, you read it from the `subkind` field of the message's `origin`, as in this example:

```typescript
origin: { kind: "task-notification", subkind: "external-event" }
```